# Worked example: abandoning a deferred call in Claude Code

A team's wrapper runs Claude Code with `claude -p` and reads its JSON output. In session `abc123`, their `PreToolUse` hook returned `"defer"` for an MCP tool, so the call was left pending for later. The MCP server has since been retired. The team is on a version from v2.1.319 onward.

**Attempt 1: an ordinary resume with a prompt.** The prompt doesn't reach Claude, because a call is pending and its tool is unavailable. The process exits with code 1, and the `result` field opens with `<tool> isn't available, so its deferred call didn't run.`

The team has two ways out. Making the tool available and resuming again would run the call. Since the server is gone, they drop the call instead.

**Attempt 2: resume with the drop variable and a prompt.**

```bash
CLAUDE_CODE_DROP_UNAVAILABLE_DEFERRED_TOOL=1 \
  claude -p --resume abc123 "Continue without that tool"
```

This run writes two results:

1. A result with `stop_reason: "tool_deferred_unavailable"` whose `result` field is empty.
2. A second result holding Claude's answer to the prompt.

Claude saw an error as the outcome of the dropped call before answering. The exit code is 0 unless that answer is an error, and the next resume of `abc123` has nothing pending. The wrapper must read on to the second result, since the first holds no text.

**A variation that fails differently.** Had the team set the variable but sent no prompt, the call would still have been dropped, yet the run would have exited with code 1. A wrapper that reads code 1 as "the call is still pending" would be wrong in that case.